The MCP Server Card Working Group measures success against four criteria. Its spec changes must be accepted by the Core Maintainers, and SDK implementations must be available. Beyond that, real-world clients with reach must implement the proposal, and real-world servers with reach must do the same. The criteria thus cover specification acceptance, SDK support and adoption on both sides of the Model Context Protocol.